"Which side do you mostly represent?" is the question that the cold-start-interview skill of the litigation-legal plugin (GitHub repository anthropics/claude-for-legal) asks right after the role question. The four answers are plaintiff/claimant, defense/respondent, both, and varies by matter. The skill calls the answer "load-bearing" for risk-calibration framing, demand-letter posture, discovery stance and the way chronologies are built. It feeds five commands: /demand-draft, /demand-received, /subpoena-triage, /chronology and /claim-chart.